**Pointing a backdrop at its shader file**

When a Claude Code mod animates the backdrop of the Desktop app's Code tab (v2.1.326 or later), the app must know where the GPU code lives. Write that location directly as a quoted string rather than a variable or a computed value, and count the path from the JavaScript file doing the drawing. If `register.js` and `glow.ts` both sit in the mod's `hooks` directory, the path is `'./glow.ts'`. It goes in the `module` prop of the `Shader` element, written as `module: './glow.ts'`.